A logistics company charts response times for its streamed dispatch assistant, grouped by service tier, inference location and speed. A few points belong to replies that switched models halfway, and the analyst asks which attempt those labels describe.

In a stream that uses server-side fallback on the Claude API (beta, header `server-side-fallback-2026-07-01`), three fields come from the `message_start` event: `usage.service_tier`, `usage.inference_geo` and `usage.speed`. They describe the attempt that opened the stream. After a refusal partway through, that is the requested model's attempt, even though a fallback model wrote the end of the reply.

The chart shouldn't attribute those values to the finishing model. The analyst can flag switched replies by the `fallback_message` entry in the final `message_delta`, which names the model that took over, and plot them separately.